**What is the "Claude Code Day Zero Questionnaire" that shows up in Anthropic's founder profiles?**

The Claude Code Day Zero Questionnaire™ is a feature of "Day zero: founder stories," Anthropic's series profiling the builders behind startups. It puts the same "silly questions" to each founder in order to learn more about the person behind the keyboard. Kostiantyn Vlasenko, who created the stress management iOS app Respiro with Claude Code, answered it in the profile dated May 1, 2026. His questions covered who or what inspires him, what he would have done differently, the title of a book about his startup journey, his workspace, and how many browser tabs he had open.